A man calling about a faulty appliance has waited half an hour, been passed between departments and told his story three times. The company's customer experience lead reads his complaint and asks what a better version of that call would look like.

Anthropic's case study on Amazon Q in Connect, the Claude-powered customer service assistant of Amazon Connect, describes one. According to the case study, end-customers get faster and more consistent experiences. Instead of waiting 30 minutes for answers, they receive instant, personalized responses based on their full context and history. When they do need to speak with an agent, they connect with someone better equipped to help thanks to AI assistance. The stated result is that customers avoid transfers and repeat explanations, two of the things that frustrated this caller.